A project ID by itself is not enough to see which chats sit in a classic (chat-bundling) claude.ai project. The Compliance API for Claude Enterprise also wants one or more user IDs, which List organization users supplies. Those go in `user_ids[]`, next to the project in `project_ids[]`, on a List chats request:

```bash
curl --fail-with-body -sS -G \
  "https://api.anthropic.com/v1/compliance/apps/chats" \
  --data-urlencode "user_ids[]=$USER_ID" \
  --data-urlencode "project_ids[]=claude_proj_01KGp4eZNug9ri4kE35RSppq" \
  -H "x-api-key: $ANTHROPIC_COMPLIANCE_ACCESS_KEY" \
  -H "anthropic-version: 2026-10-21"
```